**I write MCP servers. Was the stateless proposal only about ops and load balancers, or was there something in it about my code too?**

Server code was one of its explicit concerns. SEP-2575, "Make MCP Stateless", created on 2025-06-18, said the stateful Model Context Protocol (MCP) model placed a significant burden on developers. On the server side, you had to implement logic to create session state for each client, manage it, and eventually garbage-collect it. The proposal identified that lifecycle code as a common source of bugs and memory leaks. It proposed replacing the state-establishing initialization handshake with stateless alternatives, and listed simpler server-side logic among the results of letting each request be processed independently.